**A plugin loads, but its `allowed-tools` field has no effect**

Skills and commands packaged in a Claude Code plugin can carry an `allowed-tools` field. On a machine governed by organization policy, a plugin may load as usual while Claude Code disregards that field, unless the source is one of the exempt ones. Administrators get this behavior, which never keeps the plugin itself from loading, from the managed setting `allowManagedPermissionRulesOnly`.